An update to an MCP (Model Context Protocol) OAuth vault credential in the Claude API covers two ways of authenticating to the OAuth token endpoint. HTTP Basic authentication is written `"client_secret_basic"`, and POST body authentication is written `"client_secret_post"`. Either can carry an optional `client_secret` to overwrite the stored one, limited to 1-512 characters in the Basic form. This works for credentials already on one of the two methods, and the update doesn't switch between them.

```json
{"auth": {"type": "mcp_oauth", "refresh": {"token_endpoint_auth": {"type": "client_secret_post", "client_secret": "NEW_CLIENT_SECRET"}}}}
```

In the beta Update a Credential endpoint, this object is `auth.refresh.token_endpoint_auth`.